**Q: My understanding is that the Grasp plugin can only report on monitors that already exist and can't start a new one. Is that so?**

That is mistaken. The `monitoring` skill of the Grasp plugin for Claude covers starting a recurring monitor and stopping one, in addition to reporting. The skill is for Grasp company monitors and monitored values. On the reporting side, it covers what is being watched, what changed since a date, what changed during a period, and summaries of monitor updates. You could ask which companies are under watch, ask for the changes since a given day, request a summary of recent updates, or ask to end a recurring monitor, and each request falls within this skill's described scope.